**I'd like one API call to use Anthropic's Word Skill together with a house-style Skill that we made. Where does each one go in the request?**

Both go in the same place: `container.skills` in your Messages API request. Add one entry per Agent Skill, and give each entry a `type` and a `skill_id`. The request must also include the code execution tool, since Skills run in its container.

For Anthropic's Word Skill, the `skill_id` is `docx`. The other pre-built IDs are `pptx` for PowerPoint, `xlsx` for Excel and `pdf` for PDF. Your house-style Skill has to be created and uploaded through the Skills API (`/v1/skills` endpoints) before you reference it. After that, the Claude API treats pre-built and custom Skills identically, so you list them side by side.